The `status` object on an agent reports the progress of a pause on a self-hosted Claude Managed Agents server. A pause request returns the agent with this object, for example:

```json
{
  "type": "pausing",
  "paused_reason": {
    "type": "manual",
    "paused_by": { "type": "api_actor", "api_key_id": "server" },
    "paused_at": "2026-11-30T19:47:31.371070Z"
  }
}
```

Here `status.type` is `pausing`. It becomes `paused` afterward, usually within 30 seconds, and `paused_reason` records the kind of pause, who set it and when.